A bench biologist, a computational researcher and a clinical scientist all fall within the intended audience of one Claude Academy offering, even if none of them has worked with AI before. No AI experience is needed. What the three share is that they are practicing scientists in the life sciences, the group served by the beta course AI Fluency for Scientists.